**We'd like to absorb some of a customer's Claude usage and pass the rest on to them. Can Linked billing split it like that?**

Yes, because Linked billing (beta on the Claude API) lets you pick the payer request by request. For requests that your operator service account sends for a linked customer, the body's `billing_policy` field controls it:

- `bill_to` set to `user_profile`: the customer pays.
- `bill_to` set to `self`, or no `billing_policy` at all: you pay.

This body fragment charges the customer:

```json
"billing_policy": { "bill_to": "user_profile" }
```

Requests that send `billing_policy` need the beta header `user-profiles-billing-2026-10-01`. Paying yourself isn't available if Anthropic has limited your organization to billing customers.